**Q: Why is Anthropic both writing to and reading from the bucket we set up as customer-owned storage?**

Both directions are expected. With customer-owned storage, the bring-your-own-storage option of Enterprise Frontier Safeguards, Anthropic's systems write your Sealed Safety Data to your bucket. They then read it back in order to run automated safety monitoring, the check of prompts and responses for misuse.

Owning the storage doesn't remove that check, because it runs in every workspace that uses Enterprise Frontier Safeguards. It's fully automated, so no person sees your content at that step, and it generates no `anthropic_access` event (the Access Transparency record of a person at Anthropic viewing your data). With an Amazon S3 bucket, AWS CloudTrail is the place to look at Anthropic's calls.